Some parts of creating a Linked billing (beta) app in the Claude Console can wait, and one can't. The client authentication prompt and the **API authentication** screen may both be deferred with **Skip for now**; the app gets created anyway, and its page points out the remaining setup until the settings are filled in. Agreeing to the Linked Billing Beta Terms for the organization happens earlier and is required, through the checkbox labeled **I accept Linked Billing Terms on behalf of**.